BLAST serves as an example of technology development in the Optimization Function Selection skill of Anthropic's bio-research plugin. On the X-axis, how widely it is used, the skill rates it VERY HIGH, noting use by virtually all molecular biologists. On the Y-axis, how critical it is, the rating is LOW-MEDIUM, as the skill considers BLAST helpful but rarely essential. It concludes that extreme breadth of use gives enormous cumulative impact and suggests the framing "Enables rapid sequence comparison across all biological databases".